**Taking your S3 bucket off a workspace with the Admin API**

To make a Claude Platform workspace stop pointing at your own Amazon S3 bucket in Enterprise Frontier Safeguards (EFS), which is in beta, find every storage setting on the workspace that names the bucket and give it the type `internal`. There are two candidates, both inside `inference_data_privacy`: `safeguards_storage` and `transcripts_storage`. When the bucket appears in both, a single workspace update can change them together. In the Python SDK, that part of the `inference_data_privacy` argument looks like this:

```python
{
    "safeguards_storage": {"type": "internal"},
    "transcripts_storage": {"type": "internal"},
}
```